A default risk matrix, default citation style and generic privilege-log format are what a generic configuration produces, because matter intakes, portfolio statuses and brief drafts all read from it. Supplying actual severity bands, the settlement authority ladder and brief structure separates "a litigation AI tool" from "a tool that triages and drafts the way you do." The pivot fact for firm-side users and the seed documents (uploaded exemplars) are singled out as especially load-bearing. The litigation-legal plugin's `/cold-start-interview` skill makes this argument to users who object to setup time.